The noise floor of an eval is the size of score movement that chance alone can produce, written as something like ±X on a metric. When hill-climbing a Claude-powered app, where each round applies a change and then keeps or reverts it according to the score, the floor decides which changes deserve a round. A change with an effect smaller than the noise floor is kept or reverted largely by chance, so rounds are best spent only on changes the eval can see.